**Writing a rule for labeled files with `purview_sensitivity_labels`**

*Q: My rule flags a Claude upload as labeled whenever the Purview result's `type` is `found`. It's firing on files with no label at all. What am I missing?*

`found` alone doesn't mean that the file had a label. In the Claude Compliance API, the `purview_sensitivity_labels` field on `claude_file_uploaded` activities (from `GET /v1/compliance/activities`) reports a file's Microsoft Purview sensitivity labels at upload, and it can be `found` with an empty `labels`. That combination is the only result meaning the file had no label.

So test the entries of `labels`, not only `type`. Don't count any other result as unlabeled, and if you receive a `type` that you don't recognize, treat it as an answer that is not known.